An original PDF stays intact after page organization when the result is saved as a new file, and that is how the page organization tools in PDF Tools behave. For changes applied to the same file, which the plugin's Claude marketplace listing calls same-file mutations, there is automatic backup behavior together with tracking of the active document. According to that listing, PDF Tools keeps these edits on the local machine.